Eight SDK languages for the Claude API report prompt cache reads through four different expressions. Snake case, matching the API's own field name, applies in Rust, Ruby, TypeScript and Python. C# and Go capitalize each word, PHP uses camelCase with arrow access, and Java chains method calls. Every expression yields the count of tokens served from cache on that request.

```text
response.usage.cache_read_input_tokens    Python, TypeScript, Ruby, Rust
resp.Usage.CacheReadInputTokens           Go, C#
$message->usage->cacheReadInputTokens     PHP
.usage().cacheReadInputTokens()           Java
```